**Is Claude Duet still a research preview? I heard there was a waitlist to get in.**

No on both counts. Anthropic announced on December 10, 2026 that Claude Duet was out of research preview, and it said there is no waitlist. Claude Duet is Anthropic's proactive agent, which checks connected tools like your email and calendar and picks up tasks without waiting to be asked. Access still depends on your plan and location. As of that December 10 announcement, it was offered to Pro, Max, Ultra, and Team subscribers outside the EEA, the UK, and Switzerland, and Team plans had their own switch-on date of December 17, 2026.